**Frame rate, color and duration parameters in slack-gif-creator**

Anthropic's slack-gif-creator skill (anthropics/skills repository) sets three parameters for animated GIFs made for Slack. The frame rate range is 10-30 FPS, or frames per second, and a lower rate gives a smaller file. The color count range is 48-128, and fewer colors likewise give a smaller file. For duration, the skill says to keep emoji GIFs under 3 seconds; that limit is stated for emoji GIFs specifically.